Whether a newly approved security team has anything left to do depends on how it reaches Claude. People on Pro, Max, Ultra, or Team plans get access automatically, and a Team plan extends it to all of its users. An Enterprise organization needs an admin to assign the program to a custom role, while a Claude Console (API) organization needs one to assign it to a workspace. Until that assignment is made, approval alone doesn't activate the Cyber Verification Program (CVP) for them.